Cross-platform portability was the purpose Anthropic gave for publishing one of its Claude features as an open standard, a step it announced on December 18, 2025. The same update reported a new directory featuring skills built by partners and new organization-wide management for skills. The feature in question is Agent Skills, the folders of instructions, scripts, and resources that Claude loads for specific tasks.